**Auditing state changes to Claude Code Security findings**

Dismissing a vulnerability finding in Claude Code Security, restoring it, marking it fixed, and reopening it are all logged by the Compliance API under one activity type. Each entry includes a `scan_id`, and the state change appears in `action`, whose values are `"dismissed"`, `"restored"`, `"fixed"`, `"unfixed"` and `"unspecified"`. Only dismissals come with a categorized reason, found in the optional `dismissal_reason`. In `GET /v1/compliance/activities`, that type is `claude_code_security_vulnerability_updated`.